A museum's exhibit-planning tool has a "connect a service" form. Its designer drafted a single field called "service" and now asks what identifies a stored secret so the agent uses the right one.

The answer in Claude Managed Agents (beta) depends on which of two vault credential categories applies, so the form needs two variants.

MCP credentials, the types `mcp_oauth`, `static_bearer` and `wag`, are keyed by `mcp_server_url`. The form asks for the server's address, such as `https://mcp.slack.com/mcp`. At session runtime, when the agent connects to a server at that URL, the token is injected automatically.

Credentials of type `environment_variable` are keyed by `secret_name`, which is the name of the environment variable, for example `NOTION_API_KEY`. This variant asks for the variable that the curator's CLI or SDK reads. It is not yet supported with self-hosted sandboxes.